**Well under a minute versus almost at once**

Typically well under a minute passes before a memory written in one Claude Managed Agents session can be read by another running session, when both run on the developer's own infrastructure. Two syncs are needed: the writer's worker uploads the change, and the reader's worker brings it down to disk. On cloud environments the delay is close to none, as sessions see one another's changes almost immediately. The slower case comes from the interval-based sync that `EnvironmentWorker` (Python, TypeScript or Go SDK) performs for self-hosted environments.